**Plugin restoration through the Claude Tag API**

Plugin restoration means adding a removed plugin back to a Bundle, and the Claude Tag API (beta, Claude Enterprise only) allows it under two requirements. Your organization must have no restriction on changes, and the plugin must still meet the conditions for adding plugins. Satisfying those conditions may mean clearing the plugin's `not_available` settings or group settings, which can make it available to more members. Record the settings before clearing them, and reapply them once every Bundle has the plugin again.